**Where an attestation goes after it is saved**

Saving an attestation on the Security posture page in claude.ai records a person's statement of how the organization stands on one recommended control. Three places may then reflect it, and they hold different things.

| Place | What it holds | What it lacks |
| --- | --- | --- |
| Anthropic's storage | The control's latest attestation and any comment saved with it | Not exposed in full through the API, which returns no comments |
| Compliance API Activity Feed | An activity when someone attests, changes an attestation, or clears one | Some automatic endings, and all comments |
| Compliance API results endpoint | `id`, `display_name` and `rating` for each control listed | Some controls, some attestations, and all comments |

Storage applies regardless of three arrangements that might seem to prevent it. Anthropic stores attestations for organizations with customer-managed encryption keys, with zero data retention for Claude Code, and on a HIPAA-ready Enterprise plan.

Feed activities, also called events, are readable with `read:compliance_activities` or `read:org_audit`. When an attestation ends automatically, an activity appears only sometimes. The feed retains activities for 6 years, and they stay readable after the attester leaves or their account is deleted. Deleting the organization leaves them in the feed as well, although that organization's own keys stop working.

The endpoint reduces each listed control to one of four `rating` values: `passed`, `failed`, `not_attested` or `descriptive`. Because the response omits some controls and attestations, it will not always match what the page or the feed shows.